The `azure` credential supplier gets Microsoft Entra ID tokens that a self-hosted Claude Managed Agents server sends to a model gateway. Each token is issued to the server's own Azure identity, which you set up the same way as Microsoft Entra ID authentication for Microsoft Foundry. If the gateway's app registration requires an app role, assign it to that identity before you start the server. An assignment made later takes effect only when the server gets another token.